**Messages before a `compaction` block**

A `compaction` block, produced by compaction at a token threshold in the Claude Messages API, normally lets you drop the messages that come before it. Async tools add an exception. If an async tool call was still running at the block, keep those earlier messages so that the call can still accept results. The end of the call is not a signal to remove them: keep them even after the call ends.